# How an Agent Meets a Repository Skill

In Claude Managed Agents (beta, `managed-agents-2026-04-01`), a skill is a reusable, filesystem-based resource that gives an agent domain expertise and loads on demand. One way to supply skills is to keep them in a GitHub repository and mount it on a cloud-sandbox session through the `github_repository` resource. Three questions explain what happens next.

**Which snapshot is read?** The platform scans the repository as it is checked out at session start. If the resource specifies a `checkout` branch or commit, that state is scanned. If it specifies none, the default branch is scanned.

**Which paths count?** The scan looks in the root `.claude/skills` directory and expects exactly one directory level, one directory per skill:

```
.claude/skills/code-review/SKILL.md          discovered
.claude/skills/SKILL.md                      missed: no skill directory
.claude/skills/tools/code-review/SKILL.md    missed: nested too deep
```

**What does the agent receive?** For each discovered skill, the agent sees a name, a description and the path where the skill sits in the sandbox. The body comes later: when a task matches, the agent reads `SKILL.md` along with any scripts or resources that the skill ships. That file uses the same format as a custom skill uploaded through the Skills API.

The path matters when names collide. An agent can also have skills attached through the `skills` array of its definition, and a session can mount more than one repository. If a repository's `code-review` skill has the same name as an attached skill, or as a skill in a second mounted repository, neither one replaces the other. Both remain available, and each is announced with its own path.

Repository skills load without any review step, so mount only repositories that you trust.